Why might a Claude API call from C# give up well before 10 minutes have passed? Ten minutes is the default limit for non-streaming requests in the Anthropic C# SDK, but it comes with a condition. Below a threshold of 20,000, the SDK shortens its default timeout, and the limit can be as low as 30 seconds. The value compared against that threshold is `MaxTokens`, the property set on the `MessageCreateParams` object passed to `client.Messages.Create`.